**Older Habits Compared with Current Practice in the Zoom API**

The `build-zoom-rest-api-app` skill, part of the Zoom plugin for Claude in the `anthropics/knowledge-work-plugins` repository, records three places where a familiar choice is outdated or wrong.

| Topic | Outdated or mistaken | What the skill says to use |
|---|---|---|
| Marketplace app type | JWT app type (deprecated) | Server-to-Server OAuth |
| REST pagination | `page_number` (legacy, being phased out) | `next_page_token` |
| GraphQL path | `/v2/` | `/v3/graphql` |

*App type.* The deprecation is narrower than it may sound. What is deprecated is the JWT app type on the Zoom Marketplace; JWT token signatures are not. Server-to-Server OAuth is the replacement for that app type.

*Pagination.* Pagination is the way a client retrieves a long result set in parts. For REST calls, `next_page_token` is the recommended approach, while `page_number` is a legacy parameter on its way out.

*GraphQL.* Zoom offers GraphQL, described by the skill as beta, as an alternative query API to REST. It does not sit under the `/v2/` path. It is a single endpoint at `/v3/graphql` and uses cursor-based pagination. Its rate limiting is counted per field: each field equals one REST-equivalent call. Under that rule, a query with several fields counts as several calls even though it is sent as one request.